A ferry operator's customer app has used an earlier Claude generation for a long time, and the lead developer wants a checklist before upgrading. Seven considerations apply when migrating to current Claude models:

1. Be specific, describing exactly the output you want.
2. Add modifiers, words that ask for more quality and detail.
3. Request features such as animations explicitly.
4. Update thinking: on Claude 4.6 and later, use adaptive thinking and control depth with effort. Claude 4.7 and later return a 400 error for `budget_tokens`.
5. Drop prefilled responses on the last assistant turn, unsupported starting with Claude 4.6 models and Claude Mythos Preview.
6. Reduce anti-laziness prompting, since Claude 4.6 models are more proactive and might overtrigger on it.
7. Pass thinking blocks back unchanged and keep history append-only.